IronFlock's connector for Claude has two prerequisites: an IronFlock account and an API key. Once connected, access is governed by two controls. One is scoped API keys, and the other is the user permissions that already exist in IronFlock, so what Claude can reach through the connector depends on both.